# Comparison: from one Claude Code run to 24 sessions at Rakuten

Anthropic's customer case study on Rakuten describes several ways of delegating work to Claude Code. They differ in how many sessions run at once.

| Pattern | Scale | Associated with | Purpose |
|---|---|---|---|
| Single long run | One run of seven hours | Kenta Naruse, Machine Learning Engineer | Implementing a method in vLLM |
| Personal delegation | Five tasks, four delegated | Yusuke Kaji, General Manager of AI for Business | Multiplying engineering capacity |
| Parallel development | Multiple simultaneous sessions | Rakuten's teams | Eliminating bottlenecks |
| "Ambient agent" | 24 parallel sessions | Kenta Naruse | Updating Rakuten's monorepo |

**Single long run.** Naruse tested Claude Code on vLLM, an open-source library of 12.5 million lines of code in multiple programming languages. Asked to implement a specific activation vector extraction method, Claude Code completed the job autonomously in one seven-hour run. Naruse wrote no code and gave only occasional guidance.

**Personal delegation.** Kaji put the arithmetic this way: "You can have five tasks running in parallel by delegating four to Claude Code while focusing on the remaining one."

**Parallel development.** Running several Claude Code sessions at the same time is one of two augmented workflows that the case study lists. The other is AI-powered code review, which returns instant feedback on pull requests.

**Ambient agent.** When the case study was written, Naruse was building an agent that breaks complex tasks into 24 parallel Claude Code sessions. Each session handles different aspects of updating Rakuten's massive monorepo, a single repository that holds many projects' code. Done manually, the project would typically take over a month.